**Where does the protocol version go in an MCP request?**

Under Model Context Protocol (MCP) revision `2026-07-28`, it goes in the request's `_meta` field, and every request has to declare it there, not only the first one. When the transport is HTTP, the version travels in a second place as well: the `MCP-Protocol-Version` header. The header accompanies the `_meta` declaration and does not replace it, so an HTTP request carries both. This revision has no negotiation handshake, and the server accepts or rejects each request independently according to the version that the request declares.